**Code review: a `sampling/createMessage` request from an existing MCP server**

The server under review targets Model Context Protocol (MCP) version `2026-07-28` and still uses Sampling, the deprecated feature for requesting LLM generations through the client. It builds this request:

```json
{
  "method": "sampling/createMessage",
  "params": {
    "messages": [
      {
        "role": "user",
        "content": { "type": "text", "text": "What is the capital of France?" }
      }
    ],
    "modelPreferences": {
      "hints": [{ "name": "claude-3-sonnet" }],
      "costPriority": 0.3,
      "intelligencePriority": 0.8,
      "speedPriority": 0.5
    },
    "includeContext": "allServers",
    "temperature": 0.1,
    "systemPrompt": "You are a helpful assistant.",
    "maxTokens": 100
  }
}
```

**Approved.** The message has both a `role` and a text `content` object. `modelPreferences`, `temperature`, `systemPrompt` and `maxTokens` are all valid members of `params`. The preferences are shaped correctly as well: `hints` is an array of objects that each give a model `name`, and `costPriority`, `intelligencePriority` and `speedPriority` are numbers.

**Change requested.** Please delete the `includeContext` line. SEP-2596 deprecated both `"allServers"` and `"thisServer"`, and they will be removed no later than Sampling itself. Servers SHOULD avoid them. With the parameter omitted, the default of `"none"` applies.

**If the line has to stay for now.** The value is sent here without checking the client. A server SHOULD NOT use either value unless the client declares the `sampling.context` capability, which appears as `"sampling": {"context": {}}` inside `_meta.io.modelcontextprotocol/clientCapabilities`. Take care not to confuse it with `"sampling": {"tools": {}}`, found in the same place, which declares tool use support.